**Q: When Claude runs my OpenTelemetry-instrumented service through the Bash tool, will it pick up Claude Code's own OTLP endpoint?**

From Claude Code 2.1.128 onward, it won't. Since that release, subprocesses no longer inherit `OTEL_*` environment variables, the ones that configure OpenTelemetry. The change covers four kinds of subprocess: Bash, hooks, MCP and LSP.

Before 2.1.128, an OTEL-instrumented app launched via the Bash tool could inherit those variables and pick up the OTLP endpoint that the Claude Code CLI itself was using. With inheritance removed, that no longer happens. It also means a hook, MCP server or LSP server can't count on receiving `OTEL_*` values from the CLI's environment.